A data engineer at a logistics firm brings a Python script over from a partner company and runs it inside a Claude Code session. The script calls the Claude API with the key the partner supplied, and every call comes back as a 403 that says `Access restricted by network policy. Contact IT Administrator.`

Her sessions send their requests through the company's self-hosted Agent Proxy, and one cause of this 403 is a program in the session that calls the Claude API with another organization's key. The partner's key is exactly that. The fix is for the people who run the proxy to allow API keys from that organization through the Agent Proxy. Allowing the organization has a limit: it doesn't allow web fetch, URL sources, or MCP servers for programs in the session.